# Checklist: rolling out a geo pin across a multiagent setup in Claude Managed Agents

Use this list when an agent in Claude Managed Agents (beta) hands work to other agents and its model requests should run on US inference. An inference geo pin is the `inference_geo` value stored in an agent's `model` object.

**1. Confirm model support.** A model that doesn't support `inference_geo` answers the setting with a 400 error.

**2. Choose the value.** Only `"us"` and `"global"` are accepted. Without a pin, each model request follows the workspace's default inference geo at the time it is served.

**3. Set the pin and read it back.** In the Python SDK, the field sits next to `id`:

```python
agent = client.beta.agents.create(
    name="Geo-pinned assistant",
    model={
        "id": "claude-opus-5-6",
        "inference_geo": "us",
    },
    system="You are a helpful assistant.",
)

print(f"Inference geo: {agent.model.inference_geo}")
```

Java and PHP call the field `inferenceGeo`; C# and Go call it `InferenceGeo`.

**4. Align every listed agent.** In the `multiagent` configuration, both `subagents` and `workflows` carry a `predefined_agents` list. The agent itself and all agents in the two lists must pin the same geo, or none of them may have a pin. A pinned agent that lists an unpinned one breaks the rule.

**5. Compare with the workspace.** The API tests the pin against the workspace's `allowed_inference_geos` list at three moments: when the pin is set, when a session is created from the agent, and on each turn of that session.

**6. Plan for list changes.** Should the list stop allowing the pin, new sessions can't be created from the agent, and sessions already running refuse further turns. A pin that was allowed when set gets no exemption, because workspaces rely on these checks for compliance and data residency.

On Amazon Bedrock, some Managed Agents behavior works differently.